One summary number for a website audit would tempt the owner to compare it with a competitor's number, though no such number exists, and it would conceal which fix matters. For those reasons Claude is told to give no overall score when reporting on a site's search and AI visibility. The rule, stated as "No overall score," appears in the audit checklist of the seo-ai-visibility skill in Anthropic's Small Business plugin.